CrowdStrike® Charlotte AI™ is CrowdStrike's agentic security analyst. Its agentic capabilities are delivered across the Falcon platform. The product has a listing on the Claude Marketplace, where it is categorized as an "AI-native Cybersecurity Platform" and marked "Powered by Claude." The listing's tagline reads: "Accelerate outcomes with autonomous intelligence fueled by world-class expertise."